**What shape do `model` and `tools` take on `anthropic_beta_agent`? A plain model string looked right to me.**

In the Anthropic Terraform provider (beta), the model is written as an object with an `id`, and each `tools` entry is keyed by its type:

```hcl
resource "anthropic_beta_agent" "reviewer" {
  name  = "Code Reviewer"
  model = { id = "claude-opus-5-6" }
  tools = [{
    agent_toolset_20260401 = {
      default_config = { permission_policy = { auto = {} } }
    }
  }]
}
```

The permission policy follows the same keyed style: `{ auto = {} }` stands in for the API's `{"type": "auto"}`. Choosing `auto` doesn't mean every call runs unattended, since a call can pause until your client approves or denies it. Take arguments from the Terraform Registry, because API request bodies can have different shapes.